A contracts manager has a vendor agreement whose cancellation deadline is exactly 14 days away. Looking at a color-coded report, he asks whether it should appear in the top group, the next group, or both.

The renewal-tracker skill in the commercial-legal plugin of Anthropic's claude-for-legal repository defines its urgency bands as half-open intervals, meaning that a deadline lives in exactly one band. Red covers 0–13 days until the cancel-by date, orange covers 14–44 days, and yellow covers 45–89 days. His contract at day 14 is therefore orange only. Day 45 is yellow, and day 90 falls outside the default 90-day window.

The skill gives its reason: days 14, 45 and 90 each belong to one band, not two, because "an off-by-one here puts the most-urgent items into the less-urgent bucket."